**`tool_options` accumulate in the Anthropic Ruby SDK**

`tool_options`, which declares tool definition properties on an `Anthropic::BaseTool` subclass, accumulates. Calling it again merges into what was already declared, and a subclass starts from its superclass's options, so shared settings can live on a common base class. Below, `Calculator` declares only `cache_control`, yet it is sent with `strict: true` as well.

```ruby
class StrictTool < Anthropic::BaseTool
  tool_options strict: true
end

class Calculator < StrictTool
  doc "i am a calculator and i am good at math"
  input_schema CalculatorInput
  tool_options cache_control: {type: :ephemeral} # sent with strict: true as well
  # ...
end
```